**Strange one: my client has `X-Env` in `default_headers`, and a derived client sets `x-env`. I expected both to be sent. What happened?**

On the `anthropic` Python SDK 1.x those two names are a single header. Headers are merged case-insensitively, and the later entry replaces the earlier one of the same name, whatever its casing.

```python
# client was created with default_headers={"X-Env": "staging"}
scoped = client.with_options(default_headers={"x-env": "canary"})
```

Requests made through `scoped` carry one header with the value `canary`. The rule covers all four places custom headers come from: `default_headers`, `extra_headers`, `with_options(default_headers=...)` and the `ANTHROPIC_CUSTOM_HEADERS` variable. If you need both values delivered, send one comma-joined value such as `"staging,canary"`.